**Q: Which cost field lines up with the "Your spend" column on the User profiles page? I summed `list_amount` and got a much bigger number.**

Sum `amount` instead. On the cost endpoint of the Usage and Cost Analytics API, the two fields behave like this under Linked billing (Claude Platform OAuth, in beta):

| Field | You pay | Your customer pays |
| --- | --- | --- |
| `amount` | The request's cost | 0 |
| `list_amount` | List price | List price |

For a request that you pay for, `amount` is the same measure as **Your spend** in the Claude Console. A request billed to the customer contributes 0 to `amount`, just as it adds nothing to **Your spend**. Because `list_amount` holds the list price whoever paid, your total included the customer-paid requests too.